**Q: How can I tell in JavaScript whether a browser is able to capture the screen, before I offer sharing in my embedded Zoom meeting?**

A: Test for `getDisplayMedia` on `navigator.mediaDevices`. The browser-support reference in the Zoom plugin for Claude (`partner-built/zoom-plugin` in anthropics/knowledge-work-plugins) uses this feature detection for the Zoom Meeting SDK for Web:

```javascript
// Check screen capture support
const hasScreenShare = navigator.mediaDevices && 
                       typeof navigator.mediaDevices.getDisplayMedia === 'function';
```

The expression first confirms that `navigator.mediaDevices` exists, then that its `getDisplayMedia` member is a function. Separately, the same reference says that sending a screen share is for desktop browsers only, and that Safari users in Client View need macOS Sonoma and Safari 17+.